**Secrets get rolled out separately from config where I work, so `CMA_MAIL__PASSWORD` would land a day before the `mail` block. I heard that any mail setting forces the required ones. Does that hit our self-hosted Claude Managed Agents server?**

Not through that rule. The startup check that demands `mail.host`, `mail.from` and `mail.recipients` fires when any `mail` setting is present *except* the password. `CMA_MAIL__PASSWORD` is the one value that doesn't trigger it, while `mail.port` or `mail.username` would.

A second rule still applies, though. `mail.username` and `mail.password` are meant to be set together or not at all. With only one of them the server can't send email, and in some cases it also doesn't start. The risk detection settings describe those cases, so check them before you roll out the password alone.